Supplier spec sheets pile up at a skateboard shop while its listings show missing deck widths. The same two employees also write the holiday campaign and guess at markdowns with a calculator.

The merchant agent in Claude for commerce, an open-source blueprint to fork and adapt, helps with all three chores. It improves listing content and fixes catalog data using material the operator supplies, such as those spec sheets. It drafts marketing campaigns with audiences, placements, and a budget. It recommends price changes and promotions inside the store's guardrails and shows a margin preview.

Each of these writes arrives as a staged change on a preview card and applies only once a person approves it outside the conversation. The developer implements the agent's backend interface over the shop's catalog, pricing, and campaign systems.